To log the exit code of a process that failed during a `query()` call in the Python Agent SDK, read the `exit_code` attribute of the caught `ProcessError`. A different problem, a response that fails to parse, has its own exception type, `CLIJSONDecodeError`. Giving each a separate `except` clause lets the program report which of the two occurred.

```python
from claude_agent_sdk import query, CLIJSONDecodeError, ProcessError


async def main():
    try:
        async for message in query(prompt="Hello"):
            print(message)
    except CLIJSONDecodeError as e:
        print(f"Parse failure: {e}")
    except ProcessError as e:
        print(f"Exit code: {e.exit_code}")
```